A competitive intelligence researcher faces a long list of rival drugs. Some hit the same target as her company's candidate, some have failed, and one seems to appear under both a code name and a brand name. She needs the list sorted.

In the asset-comps skill from Anthropic's anthropics/life-sciences repository, the Phase 1 file `enumeration.json` gives each competitor one `category` out of six, a numeric `threat_level`, and a list of `aliases`:

```json
"aliases": ["[code name, brand name or a regional partner's name]"],
"category": "[same_target|target_specific_soc|baseline_soc|adjacent_mechanism|other_pipeline|withdrawn_failed]",
"threat_level": 1
```

She can group the list by `category`, separating `same_target` drugs from `withdrawn_failed` ones, and order it by `threat_level`. The `aliases` list keeps a drug's code name, brand name or regional partner's name on the same record, so she can match the different names to one competitor.